At three in the morning, a junior engineer on call followed a colleague's notes for a database failover, got stuck halfway, and found nothing on how to undo the change or whom to wake. Dana, the operations lead, has to rewrite those notes.

What she needs is a runbook, a written operational procedure, and the `documentation` skill in Anthropic's Engineering plugin lists five things that one should contain:

- When to use this runbook
- Prerequisites and access needed
- Step-by-step procedure
- Rollback steps
- Escalation path

The old notes held only the procedure. The last two items are the ones the junior engineer was missing: rollback steps say how to undo the work, and the escalation path says who is contacted next. With the plugin installed, Dana can trigger the skill with the phrase "write a runbook".